A clinic's office manager knows her Asana project as "Front desk" and her colleague as "Priya". She wants a script to refer to them, but typing those names into the requests is not how the API identifies things.

Asana references resources by their string `gid`, not by name. The asana-api skill's reference in Anthropic's claude-tag-plugins repository adds that the legacy numeric `id` is gone. Names must be resolved to gids first through the list endpoints for workspaces, projects, users and tags. She can call `GET /workspaces`, then `GET /projects` and `GET /users` for that workspace, and take the `gid` beside each `name`.

For her own account there is a shortcut. Most user-valued params accept the literal `me` for the authenticated user, as in `assignee=me` or `assignee.any=me`:

```
GET /tasks?assignee=me&workspace=WORKSPACE_GID
```